Ines keeps a personal list of hosts that her sandboxed Claude Code commands may reach. An open-source project she just cloned ships its own list in the repository, and she worries it will overwrite hers. Her plan is to copy every entry into one file by hand.

That copying is usually unnecessary. Claude Code merges the array sub-keys of `sandbox.network` across settings scopes. Her `~/.claude/settings.json` contains:

```json
{ "sandbox": { "network": { "allowedDomains": ["github.com"] } } }
```

The project's `.claude/settings.json` contains:

```json
{ "sandbox": { "network": { "allowedDomains": ["*.npmjs.org"] } } }
```

After merging, both entries are pre-allowed, which also means a project can widen what her commands reach. The exception is when Claude Code ignores repository entries; in that case the project's domains are not added to her user list.